Which model condenses the older turns when a long chat on Claude Platform crosses its token limit? It is always the one the request itself names. Suppose a coding assistant runs on Claude Opus 5.5: every automatic summary of its history comes from Claude Opus 5.5 too, with no setting that routes that step to a less expensive model. This same-model rule is a current limitation of threshold compaction, the beta feature enabled with a `compact_20260112` edit.